**I want different columns in my hillclimb `report.html`. A teammate says that means writing our own adapter. Is that right?**

It isn't necessary. The adapter is the piece that reads your run directory and produces the hillclimb/v2 `state.json`, and the built-in one already supports overrides. When `perf_fields` (runtime fields such as latency) and `metrics` (grading criteria) are present in `.claude/hillclimb/<flow>/_state.json`, it passes them through. Writing that file is how you change the columns:

```json
{
  "metrics": [{ "id": "correct", "kind": "binary" }],
  "perf_fields": [
    { "id": "tool_calls" },
    { "id": "latency_s", "unit": "s" }
  ]
}
```

Watch the leading underscore: `_state.json` is the input you write, and `state.json` is what the adapter produces for the renderer.